**Q: We usually run Aurora with containers on ECS. What would have to change to use that with the riv2025-long-horizon-coding-agent-demo pipeline?**

Both choices need extra work, because the default pipeline of `anthropics/riv2025-long-horizon-coding-agent-demo` assumes Lambda + API Gateway + DynamoDB. The CI/CD note under `data_layer` in the repository's `BUILD_PLAN_TEMPLATE.md`, the template for a project's `BUILD_PLAN.md`, spells out two consequences. Other databases, with RDS and Aurora as the named cases, require VPC configuration in CDK. Non-Lambda compute, with ECS and App Runner as the named cases, requires new deploy workflows. An Aurora and ECS project therefore meets both conditions: VPC configuration in CDK for the database and new deploy workflows for the compute. The repository is an archived AWS re:Invent 2025 demo that receives no further updates.